A request with `"compaction": {"type": "summarize"}` (on-demand compaction, a Claude API beta under `compact-2026-09-04`) has to leave several parameters out. `context_management` cannot be combined with on-demand compaction on one request. Three output controls must also be omitted: `stop_sequences`, `output_config.format`, and a `tool_choice` of type `any` or `tool`. Those three would do nothing on a summarization call, and the API rejects them. In the Ruby SDK the format field is `output_config.format_`.